**Q: I want to learn MCP from Anthropic directly. Is there a structured course, and how is it laid out?**

Yes. Claude Academy offers a course called "Introduction to Model Context Protocol", which covers MCP, the open standard named in its title. The course is organized into four parts, in this order:

1. Introduction
2. Hands-on with MCP servers
3. Connecting with MCP clients
4. Assessment and wrap up

The order moves from introductory lessons to the server side, then to the client side, and finishes with an assessment. You can find it under Courses on Claude Academy. If you follow the outline from top to bottom, you meet the MCP server lessons before the lessons on implementing a client.